The Code Review Plugin's `/code-review` command divides a pull request review among 4 agents that run in parallel. Agents #1 and #2 audit the changes for compliance with CLAUDE.md, the repository's guideline files. Agent #3 scans for obvious bugs, looking at the changes themselves and not at pre-existing issues. Agent #4 analyzes git blame and history to find issues that depend on context. The plugin is published in Anthropic's claude-plugins-official repository.